Every Friday a marine-equipment supplier's product manager pastes screenshots of a claude.ai project's file panel into a slide. A developer offers to generate the list automatically.

The Compliance API's List project attachments endpoint fits, for Claude Enterprise organizations holding a Compliance Access Key with `read:compliance_user_data`. One GET request returns one page with `data`, `has_more` and `next_page`:

```bash
curl --fail-with-body -sS -G \
  "https://api.anthropic.com/v1/compliance/apps/projects/$PROJECT_ID/attachments" \
  -H "x-api-key: $ANTHROPIC_COMPLIANCE_ACCESS_KEY" \
  -H "anthropic-version: 2026-10-21"
```

If `has_more` is `true`, the next request adds the opaque `next_page` token as the `page` query parameter:

```bash
curl --fail-with-body -sS -G \
  "https://api.anthropic.com/v1/compliance/apps/projects/$PROJECT_ID/attachments" \
  --data-urlencode "page=$NEXT_PAGE" \
  -H "x-api-key: $ANTHROPIC_COMPLIANCE_ACCESS_KEY" \
  -H "anthropic-version: 2026-10-21"
```

The loop ends only when `has_more` is `false`. A short or even empty page can arrive while `has_more` is still `true`, so page size is no signal to stop.